# `Skill(name)` and `Skill(name *)` permission rules

`Skill(name)` and `Skill(name *)` are the two forms of Claude Code permission rule for a specific skill. The first is an exact match, and the second is a prefix match with any arguments. Either form can go in an allow rule or a deny rule:

```text
# Allow rules: skip the prompt
Skill(commit)
Skill(review-pr *)

# Deny specific skills
Skill(deploy *)
```

An allow rule skips the prompt for the skill it matches. Adding allow rules doesn't limit Claude to the skills they name.